**Q: Already have a skill written. Can skill-creator critique it?**

It can. Reviewing skills is one of the jobs that Anthropic's Complete Guide to Building Skills for Claude assigns to the skill-creator skill, alongside creating them and improving them iteratively. In a review, skill-creator flags common issues, namely vague descriptions, missing triggers and structural problems. It identifies potential risks of overtriggering, where a skill loads for irrelevant queries, and of undertriggering, where a skill fails to load when it should. It also suggests test cases based on the purpose the skill states. The guide notes that it does not execute automated test suites.